A developer at a travel agency built a trip helper on the Claude API. It always makes exactly two requests: one to ask, one to return tool output. Whenever Claude wants another lookup, the script stops with no answer for the traveler.

The Claude Cookbook notebook "Extended thinking with tool use" handles this with a loop, written for the Anthropic Python SDK and Claude Sonnet 5.5 (`claude-sonnet-5-5`). The history starts as a list holding the first user message. While the response's `stop_reason` is `"tool_use"`, meaning Claude is asking for a tool, the code runs the tools and sends a follow-up request. The loop exits once Claude gives its final answer.

```python
full_conversation = [user_message]
while response.stop_reason == "tool_use":
    full_conversation.append({"role": "assistant", "content": response.content})
    tool_results = []
    for tool_use_block in (b for b in response.content if b.type == "tool_use"):
        tool_result = weather(tool_use_block.input["location"])  # your tool function
        tool_results.append({
            "type": "tool_result",
            "tool_use_id": tool_use_block.id,
            "content": json.dumps(tool_result),
        })
    full_conversation.append({"role": "user", "content": tool_results})
    response = client.messages.create(
        model="claude-sonnet-5-5",
        max_tokens=16000,
        thinking={"type": "adaptive", "display": "summarized"},
        output_config={"effort": "xhigh"},
        tools=tools,
        messages=full_conversation,
    )
```

Here `response` starts as the reply to the first request.